**Why one fixed join rule breaks resumed Claude replies**

An app that always inserts a space turns "and distri" plus "butes" into "and distri butes". One that never inserts a space turns "appears as" plus "a single" into "appears asa single". Neither rule is safe, because a streamed reply from the Claude Messages API can be cut either between words or partway through one. A cut between words calls for a space, and a cut inside a word calls for nothing. This decision is the join step of stream resumption, a text-only technique for Claude 4.6 and later models.